**Why a `sed -i` change missed your rule in Claude Code**

Suppose Claude modifies a file with `sed -i` and shows no sign of the conventions you wrote for that file. Changing a file through a shell command like this one does not cause Claude Code to load a rule that is limited to matching files, even when the file fits the pattern. This is a limit of path-scoped rules, meaning rules in `.claude/rules/` with a `paths` field. Instructions that must cover such changes belong in a rule loaded at session start, one that has no `paths` field.